**Decision guide: what happens to a matter's record at and after closing**

This guide applies to the matter-close skill in the litigation-legal plugin of Anthropic's claude-for-legal repository. A matter is one dispute in an in-house counsel's portfolio. It has a row in the matter log, `_log.yaml`, and a folder named for its slug (its short identifier).

**The matter has ended and the intake file looks out of date. Should it be rewritten?**
No. The skill has Claude add a closing block at the end of `~/.claude/plugins/config/claude-for-legal/litigation-legal/matters/[slug]/matter.md` and leave the earlier sections unmodified. Those sections are the historical intake, and the final history entry compares actual cost against the exposure range they contain.

**The matter is closed and no longer needs tracking. Does the skill remove it?**
It does not. Closed matters stay in `_log.yaml` and on disk, since the skill treats them as "the training set for the portfolio's judgment." All existing fields in the log row are retained. To see only live work, use `/portfolio-status`, which filters closed matters out of active rollups.

**An appeal has been filed in a matter that was already closed. Can it be switched back on?**
Re-opening is outside what the skill does. The prescribed route is a new matter that references the closed one in `matter.md`.

**Related litigation has appeared after closing. Is the answer different?**
The skill handles this the same way as an appeal: open a new matter and cite the closed one in `matter.md`. The closed matter remains in the log and on disk, where the reference can point to it.